**Q: Save fails when enabling Enterprise Frontier Safeguards. I picked our bucket under Sealed Safety Data storage and left the other storage field empty. Platform: Claude Models on Google Cloud (Anthropic managed).**

The empty field is the cause. Enterprise Frontier Safeguards (EFS, in beta) on this platform has two storage settings, and one bucket goes in both. After choosing it under **Sealed Safety Data storage**, choose that identical bucket under **Safety Case and Transcript storage**. Leaving the second one blank makes the save fail. Once a bucket is saved there, the setting can't be cleared for as long as the workspace stays on EFS. Should the Claude Console not display **Safety Case and Transcript storage** at all, contact your Anthropic account team before saving.